A shell command running in Claude Code's Bash sandbox may be unable to write to certain paths, including configuration files like `.zshrc`, `.vscode`, or `.git/hooks` within your working directories. To find out which additional paths are affected in the session you're in, type `/sandbox`, open the **Config** tab, and read the row labeled **Writes denied**.